**Get Chat Project Usage (Claude API, beta organization analytics)**

Get Chat Project Usage is an endpoint in the beta organization analytics part of the Claude API, listed under the Chat group of app analytics. It is called with the HTTP GET method on this path:

```
GET /v1/organizations/analytics/apps/chat/projects
```

The response reports chat activity broken down by project, covering one given day. Results use cursor-based pagination, which means they arrive in pages and a cursor marks the position from which the next page continues.